**A usage log row full of zeros**

Priya maintains a dashboard that records token counts for every Claude API response her team's expense agent receives. One row shows zero input and zero output, although the response clearly asked for several expense lookups. She suspects a logging bug.

Her agent uses programmatic tool calling (PTC), in which Claude's code calls tools from the code execution environment, and a published example shows the same pattern. In the example run of the Claude Cookbook PTC tutorial (November 24, 2025, model `claude-sonnet-4-6`, Python SDK), one response held only eight `get_expenses` calls from the code execution environment. It reported 0 input, 0 output and 0 total tokens. The response before it, where the model wrote the code, reported 4,134 input and 539 output tokens.

Priya can check her zero row by seeing whether every block's `block.caller["type"]` is `code_execution_20250825`, which marks calls made by the code.